Confining a process on Windows can be built around a separate local user account. Outbound traffic is fenced with the Windows Filtering Platform (WFP), keyed on that account's security identifier (SID). The process holds a write-restricted token, and the working tree carries explicit access control entries (ACEs). This is the Windows design of Anthropic Sandbox Runtime (`srt`), and the dedicated account it uses is called `srt-sandbox`.